**A friend mentioned a Claude plugin called Borders. I assumed it only shows how long the line is at a land crossing right now. Is that all it does?**

No, its listing in the Claude marketplace describes more than that. The listing's summary of Borders reads: "Border and airport waits now, the usual week, when to leave and which crossing to take." So airports are included alongside borders, and the current wait is one of four things it names. The other three are the waits in a usual week, when to leave, and which crossing to take. This is how the listing on claude.com presents the plugin, which is made by system operator and marked "Anthropic verified".